**I need a field-by-field list for our runbook. With Claude Tag read-only mode on, what happens when a person edits each API-managed setting?**

These results apply to manual edits in claude.ai and Slack on channels, group direct messages, workspaces, and the Slack defaults. The Claude Tag API is in beta for Claude Enterprise organizations only.

- `enabled` (whether Claude is on): always refused.
- `guest_policy`: always refused.
- `instructions` and `model`: refused, except when the edit is made in Slack on a group direct message.
- `environment_id`: refused, except to start or stop using a self-hosted runner pool.
- `reply_mode`: allowed.

Note in your runbook that an allowed edit can replace a value set through the API, since the later change wins.